A site reliability engineer asks her coding agent for the first step of a workshop and is puzzled when it stops, leaving the rest unfinished. In Anthropic's "Ship Your First Managed Agent" workshop, this is intended. Its `AGENTS.md` tells the coding agent to do one part per request and then stop, even when the next part looks easy.

The unfinished placeholder functions, called stubs, must keep raising `NotImplementedError`, because the dashboard uses them to show which parts are on.

Order matters too. If she asks for Part 3 while Part 2 is still a stub, the coding agent is told to do the earlier part first and say so. The only exception to the one-part rule is an explicit request for all of it, such as "build everything".